One cURL request returns one page, so a shell script that stops there can miss rows of a Claude Enterprise cost report by claude.ai project and project tag (beta). The script has to repeat the identical request, each time passing along the value that the Usage and Cost Analytics API supplied for the following page. That value is `next_page`, it goes in the `page` parameter, and the loop ends when `has_more` is `false`. Using the `ant` CLI or an SDK removes this work.